The new Claude experience merges Claude Cowork and chat into a single entry point. There is no mode to choose before starting: a person asks for what they need, and Claude can decide which tool to use. The same conversation handles a quick question as well as more complex work such as research, reports, spreadsheets, and presentations. Anything that used to be possible only in Cowork is available from any conversation. The merged experience is rolling out in stages on Pro, Max, and Ultra plans, and on Team and Enterprise plans it is available where Chat and Cowork unified is turned on.